Take two access problems in Claude Managed Agents. In one, each user has their own credentials for a third-party service, and you want to register them a single time and point to them by ID whenever a session is created. Vaults solve that one. In the other, the agent should reach an OAuth-protected MCP server under its own identity, without leaving you a secret to keep. There the answer is a workload authorization grant, which is signed and short-lived.